Six cost-cutting tickets sit unsorted on the board of a team that builds a meal-planning app on the Claude API. Some would reduce waste, others would make the assistant think less or hand work to a cheaper model, and nobody knows where to begin.

Claude API cost levers divide into two kinds. Free wins lower the bill without lowering output quality: prompt caching, input-token hygiene, loop hygiene, output-token hygiene and batch processing. Tradeoff levers exchange cost for intelligence: budgets, effort, model choice and multi-model architectures.

The team sorts each ticket into one group and works the free wins first, starting with prompt caching. Tradeoffs come afterwards, because each changes what the model can do, and overshooting costs quality that free wins never touch. One caution applies within the first group: batch processing adds latency, so it suits only traffic that no one is waiting on.